A task-shape preflight is the check that must come before any multi-model topology, meaning a team of models sharing a task, is tried in an eval-driven cost-reduction search for a Claude app. Topologies are Step 6, the last position in the search order, and the usual verdict is not to use one. In every comparison measured on representative benchmark evals, one strong model at the right effort beat every team shape on cost versus score. Developers should re-measure that result on their own eval.